**Detecting a breaking change in an Experimental or Beta MCP extension**

Breaking changes at these two stages leave the extension identifier untouched, so peers need another signal that they have implemented different versions. The extension SHOULD supply one in its settings object, adding the value or incrementing it with the breaking change. A missing value stands for the initial revision, and an unfamiliar value tells the receiving peer that it SHOULD NOT enable the extension. SEP-3392, the Model Context Protocol's Extension Lifecycle process created 2026-09-25, names this string `revision`.